**Two Google Cloud sign-ins, two purposes**

A freshly installed gcloud CLI (Google Cloud's command-line tool) has to be signed in, using `gcloud auth login` or `gcloud init`. That covers only the CLI's own login. Calls from Claude Code to the Google managed Claude service rely on a different set of credentials, which every user obtains by running:

```bash
gcloud auth application-default login
```

The credentials from this second command are called Application Default Credentials.